**Three edits that give an existing MCP tool a UI**

An existing JavaScript MCP tool gains an interactive view in Claude (an MCP App) after three edits. Its result needs data for the view to draw:

```js
structuredContent: { sides, count, rolls, total },
```

Its config needs a pointer to the UI resource, where `DICE_UI` holds the URI `ui://quickstart/dice`:

```js
_meta: { ui: { resourceUri: DICE_UI } },
```

Finally, the registration call itself changes. The opening `server.registerTool(` is swapped for `registerAppTool(server,`, the helper exported by `@modelcontextprotocol/ext-apps/server` in the MCP Apps SDK.